**Never-zero columns in an eval results table**

A never-zero column is a metric that cannot sensibly be zero for a real run, with `cost_usd` and `latency_s` as typical examples in an eval of a Claude app. A zero there is diagnosed as a bug in the runner script, not read as a result. Three causes are likely: a field name that does not match, a lookup that failed without reporting it, or a default value that papered over an exception. The builder stops, fixes the runner, and does not present the affected output.